A solo developer is about to add a large feature and wants a repeatable order of work with an AI assistant. Ambral CTO Jack Stettner described his Claude Code workflow in Anthropic's November 2025 article on Y Combinator startups. It had three phases:

1. **Research with Opus 4.1.** A series of subagents researched multiple areas of the codebase in parallel, and Claude produced a long research document.
2. **Planning with Opus 4.1.** Opus created a Markdown plan with discrete phases, which Stettner revised by chatting with Opus about details or editing the file by hand.
3. **Implementation with Sonnet 4.5.** Sonnet 4.5 implemented each phase of the plan.

Stettner stressed the order: "I think the most important thing is doing research before you plan."